**Which Claude Desktop release brought the switch for incognito chats?**

Ritu administers laptops for an architecture firm. She wanted to disable a few models and decide whether staff could start incognito chats, and she needed the key names for both her MDM policy (plist or registry) and her JSON file.

Claude Desktop v20.10192.0, released 2026-12-29, added seven managed configuration keys:

| MDM key | JSON path | Type | Setting |
| - | - | - | - |
| `rateChatsEnabled` | `otlp.rateChatsEnabled` | boolean | Rate chats |
| `deniedModels` | `models.deniedModels` | string array | Disabled models |
| `mcpAppWidgetsEnabled` | `mcp.appWidgetsEnabled` | boolean | Interactive content |
| `incognitoChatsEnabled` | `workspace.incognitoChatsEnabled` | boolean | Allow incognito chats |
| `locationMetadataEnabled` | `workspace.locationMetadataEnabled` | boolean | Location metadata |
| `managedProjects` | `workspace.managedProjects` | object array | Managed projects |
| `builtinBrowserSignInCodesEnabled` | `builtinBrowser.signInCodesEnabled` | boolean | One-time sign-in codes |

Her two keys are `deniedModels` and `incognitoChatsEnabled`. The JSON paths apply to local-file or bootstrap remote configuration.